A usage row from the Claude API's beta organization analytics endpoint at `/v1/organizations/analytics/usage` can show null for one of its dimension values. That happens whenever the dimension was left out of `group_by[]`, since each value stays null unless its dimension is included there. These per-row dimension values, which describe how the row's token usage is broken out, are held in the object named `BetaAnalyticsUsageGroup`.